**Q: Can my code check whether a Claude model handles PDFs or batches, rather than me hardcoding a feature list?**

Look at the `capabilities` object returned by the Claude API's beta Get a Model endpoint, `GET /v1/models/{model_id}`. In the example response, every feature has its own key holding a `supported` boolean. An excerpt:

```json
"capabilities": {
  "batch": { "supported": true },
  "pdf_input": { "supported": true }
}
```

The example shows twelve keys: `async_tools`, `batch`, `citations`, `code_execution`, `compaction`, `context_management`, `effort`, `image_input`, `pdf_input`, `server_tools`, `structured_outputs` and `thinking`. For your two cases, read `capabilities.pdf_input.supported` and `capabilities.batch.supported` from the response for the model you requested.